Picture a Slack workspace whose Claude Tag settings turn Claude on in every channel that doesn't set its own value, and one channel where Claude isn't wanted. Removing that channel from Claude Tag can backfire. Its settings are deleted for good, it inherits whether Claude is on, and Claude can reappear. When the aim is simply no Claude in the channel, keep the `anthropic_beta_claude_tag_slack_channel` resource in Terraform and write `enabled = false` in its `settings`. Anthropic's Terraform provider applies this through the beta Claude Tag API, which only Claude Enterprise organizations can use.